**Is there a flag to include project names in the cost report? And would I need a second credential to fetch them?**

The report won't carry names, and you don't need another key. A Usage and Cost Analytics API report grouped by project gives each claude.ai project as an ID in `claude_project_id` and nothing friendlier. You get names in a separate step: call the Claude Enterprise Analytics API endpoint that fits the ID (Get Chat Project Usage or Get Project Usage), authenticating with the very Analytics API key that requested the report. Then match IDs between the two responses. Reports by project are in beta, for Claude Enterprise organizations with access to project tags.